Staff at a film post-production house use Claude in three places: Claude Code on workstations, Cowork in the cloud, and Claude Tag in Slack. A pipeline developer wants one script that gathers all of these conversations.

The Compliance API splits them across two endpoint families, and both accept a Compliance Access Key with `read:compliance_user_data`.

- The local session endpoints return Cowork, Claude Code and other sessions run on users' machines or in Claude add-ins while signed in with a Claude Enterprise account.
- The remote session endpoints return Cowork sessions that run in the cloud, Claude Tag sessions started in Slack, and sessions in the new projects experience. Coverage of the last two is in beta.

The script must call both families. Claude Code cloud sessions appear in neither, unless they belong to a project in the new projects experience.